**Q: I assumed that when people use Claude Tag in Slack, it comes out of their own seat's usage, and that our monthly limit covers everything, DMs included. Right?**

Neither part is quite correct. When Claude Tag, available on Team and Enterprise plans, works in Slack channels, that work draws from your organization's usage balance, not from individual seats. The monthly spend limit caps how much of that balance Claude Tag can consume each month.

Direct messages are treated differently. A one-to-one DM from a member who has connected a Claude account runs on that member's own claude.ai account, so the Claude Tag spend limit doesn't cap it. This exception applies to members with a connected account, so plan your limit around the channel work you expect.